An author who wants to warn that a Model Context Protocol extension could break without notice has a label for the purpose: the extension MAY advertise itself as "experimental". Doing so is one way of meeting a broader recommendation that every extension SHOULD write down how it handles stability and backwards compatibility. Both the recommendation and the example label appear in SEP-2133 (Extensions), created on 2025-01-21. Protocol changes that came after SEP-2133 reached Final status are found in the current specification and its changelog.